`stop.wait(timeout=10)` does two jobs inside `run_tests`, the slow stand-in tool of Anthropic's Python async tool loop example for the Claude Messages API. It imitates 10 seconds of work, and it watches `stop`, a `threading.Event`. If the event gets set, the function raises a `RuntimeError` instead of returning its fixed summary, and the background call ends early.

```python
stop = threading.Event()


def run_tests(package: str) -> str:
    if stop.wait(timeout=10):
        raise RuntimeError("The test run was stopped.")
    # Real output is untrusted: escape its angle brackets.
    return f"{package}: 227 passed, 1 failed (test_login)"
```